**Two groups of customers, two sets of terms**

Some offerings built on Claude divide your own customers (end customers) into two groups. Those who are eligible at the time you first serve them can be given Enterprise Frontier Safeguards (EFS). Everyone else may keep using the offering, with standard data retention and human review applied to them. An offering that works under this split is one classified as promptable, the class in which EFS can go only to eligible end customers.